A parser that insists on exact CSV headers such as "Date", "Amount", "Type" can fail silently on accounting exports, because products name their columns differently. Wave's columns are "Date", "Amount" and "Account Type". In QuickBooks exports they are "Transaction Date", "Amount" and "Transaction Type". These header names and the warning about rigid parsing come from `gotchas.md`, a reference file of the cash-flow-snapshot skill in Anthropic's Small Business plugin.